**Letting a Managed Agents session run uncapped, language by language**

Lifting a session's spending limit in Claude Managed Agents (beta) is permanent: once gone, the budget can't be put back on that session. The request sends `"budget": null`. Several clients use their plain null: `budget=None` in Python, `budget: null` in TypeScript, `budget: nil` in Ruby, `Budget = null` in C#, and `--budget null` in the CLI. Others use a wrapper: `.budget(Optional.empty())` in Java, `.budget(Nullable::Null)` in Rust, and `Budget: param.NullStruct[anthropic.BetaManagedAgentsBudgetLimitParam]()` in Go. PHP passes it as an extra body parameter with `requestOptions: ['extraBodyParams' => ['budget' => null]]`.

```python
client.beta.sessions.update(session.id, budget=None)
```